Retiring an agent by archiving it has a consequence for any schedule built on that agent in self-hosted Claude Managed Agents: your server archives the scheduled deployment as well, and it stops starting sessions. To get scheduled sessions going again, set up a new scheduled deployment that uses an active agent. If you're diagnosing a silent schedule and its agent is no longer active, check whether the scheduled deployment's state is archived.